**Removed, deprecated or changed: four entries in Claude Code 2.1.323 compared**

Anthropic's changelog for Claude Code 2.1.323 uses different verbs for different kinds of change. Four entries show how the outcomes differ.

| Item | Status | Result in 2.1.323 |
|---|---|---|
| `subagentStatusLine` setting | Removed | Subagent rows always use the default look |
| A plugin's `agent` setting | Deprecated | Still applies, with a warning |
| `/logout` in a background session | Changed | Takes effect, as in a terminal |
| MCP server names in OpenTelemetry exports | Changed | Follow the current connector directory |

The removed setting and the deprecated one behave in nearly opposite ways. `subagentStatusLine` no longer controls anything, yet settings files that still contain the key load as before. The `agent` setting of a plugin keeps working, yet it draws a warning at startup, in `claude plugin list` and in `claude plugin validate`.

The `/logout` entry describes a command that went from doing nothing to doing three things. In a background session it used to have no effect. It now signs out every session on the computer, deletes stored MCP logins and plugin secrets, and ends the session.

The OpenTelemetry entry concerns a selection. Claude Code's exports report certain MCP servers by name, and 2.1.323 changed which servers are named so that the set tracks the current connector directory.